Raindrop is a listing in the Claude marketplace, found at claude.com/marketplace/plugins/raindrop-ai under the tagline "Monitor your Agent". What it supplies is an MCP server, a connector that gives a coding assistant a set of callable tools. By Raindrop's own description, the server puts a user's whole Raindrop org inside their coding assistant, and the listing carries an "Add to Claude" link for adding it.